**Stream looks frozen on Claude Sonnet 5.6, should I reconnect?**

*My client gets no thinking text for a long stretch, so I abort and resend. Sometimes my gateway times out first. There has to be a parameter I missed.*

No parameter changes this. On Claude Sonnet 5.6 and Claude Opus 5.6, each thinking summary arrives after the reasoning ends, and no request setting alters that timing. Late thinking text is expected, so keep the stream open.

The gateway timeout is fixed on your side. Either reset your client's or proxy's timer on every event in the stream, or raise its timeout.

For something to show users during the wait, the Claude API has two beta options: a streamed estimated token count, and thinking titles requested in place of summaries.